A fixed-asset accountant keeps a backup tab that tracks balances from year to year, and one year's starting figure differs from where the previous year ended. Tabs like this are supporting schedules, and the 3-statement-model skill in the model-builder plugin of Anthropic's anthropics/financial-services repository gives Claude four quality checks for them. Opening balances must equal prior-period closing balances, which is the test that this tab fails. The roll-forward logic, which carries a balance through a period, must be complete:

```
Beginning + Additions - Deductions = Ending
```

Schedule totals must tie to the line items on the main statements. Assumptions used in the schedule's calculations must match the Assumptions tab. The skill calls for these checks after the template has been populated, alongside those for the three statements.